Strategic planning and employee development get more of HR professionals' time at Anthropic because its lean people operations team handles substantially fewer tickets, a drop the company says also prevents burnout. Technical teams gain in particular, since they can locate technical documentation and debug problems with no wait in IT support queues. Anthropic attributes these effects to its internal knowledge assistant, Ask Claude.